# Decision guide: can Claude Tag sign requests to this AWS hostname?

A Claude Tag custom connector with the **AWS SigV4** credential type depends on Agent Proxy, which signs outbound requests and works out the service and region from the hostname. Check the host against these questions before you enter it in **Allowed websites**.

**Is it an `amazonaws.com` host?** If not, the request can't be signed. That rules out an API Gateway custom domain and any non-AWS API that uses Signature Version 4.

**Is the region the last part before `amazonaws.com`?** These forms are signed:

- `service.region.amazonaws.com`
- S3 virtual-hosted-style endpoints, such as `my-bucket.s3.us-east-1.amazonaws.com`
- Hosts with extra parts before the service name, such as `api.ecr.us-east-1.amazonaws.com` (the Amazon ECR API) or `abc123.execute-api.us-east-1.amazonaws.com` (the host of an API Gateway invoke URL)

**Does the region come before the service name?** Agent Proxy can't sign that layout. An OpenSearch domain endpoint such as `my-domain.us-east-1.es.amazonaws.com` is the typical case.

**Is there no region at all?** The answer depends on the service. Region-less hosts are signed for S3 and for a fixed set of services that includes IAM, STS, Route 53, CloudFront, and Organizations, so `iam.amazonaws.com` and `sts.amazonaws.com` work. For any other service they don't: `ec2.amazonaws.com` can't be signed.

Requests to hostnames outside the supported forms fail before reaching AWS.

A signable hostname is not the only condition. The ECR API host passes the hostname test, yet Claude Tag's limits on Amazon ECR and AWS CodeArtifact still hold when the connector uses a stored access key. The same is true of the limits on object names.